**`CLAUDE.md` and `AGENTS.md` loading in cloud environments**

`CLAUDE.md` and `AGENTS.md` files can load as instructions when an agent in a Claude Managed Agents (beta) cloud environment reads a file with `read`. They come from that file's directory and its parent directories, up to the sandbox's working directory. Files they reference with `@` and a path, such as `@docs/setup.md`, load too, up to five references deep. A reference can point anywhere in the sandbox, for example `@/etc/hosts`. Disabling `read` is the only way to turn this off, so treat a repository, package or archive that outsiders can write as untrusted input.